Does the line touch the body, or only describe the response? That question decides where `await` goes for async raw responses in the `anthropic` Python SDK 1.x. Descriptive values are read directly from `.elapsed`, `.retries_taken`, `.request_id`, `.url`, `.status_code`, `.headers` and `.http_response`, and awaiting them is wrong. Body access goes through the coroutines `read()`, `text()`, `json()` and `parse()`, or through `async for` over `iter_bytes()`. The class with this split is `AsyncAPIResponse`, returned by `.with_raw_response` on async clients.

```python
r = await client.messages.with_raw_response.create(...)
print(r.retries_taken, r.elapsed)
async for chunk in r.iter_bytes():
    print(chunk)
```